**Q: Where does Claude Code keep my output style choice? One session is complaining about a settings file it doesn't load.**

Output styles go into local settings, which Claude Code keeps in the file `.claude/settings.local.json`. Not every session loads that file. When you're in a session that doesn't, Claude Code shows this message:

```
Output styles are saved to local settings (.claude/settings.local.json), which this session doesn't load
```

So the complaint you're seeing describes a mismatch: the place where Claude Code saves output styles is `.claude/settings.local.json`, and your current session isn't reading its settings from there.